# Welcome note for a new teammate: how our Claude Managed Agents project is laid out

You will be working on our release-notes assistant, which runs on Claude Managed Agents (beta). Two terms come up constantly. An *agent* is a stored configuration holding the model, system prompt, tools, MCP servers and skills. A *session* is one run that references an agent and gets its own container as a workspace.

**The agent comes first.** A session cannot exist until an agent does, so creation is a one-time setup step, and each run only starts a session:

```
POST /v1/agents        once
POST /v1/sessions      every run
```

If the assistant's prompt needs adjusting, please don't make a second agent. Agents are versioned: an update that changes one produces a new version, and sessions already running stay on the version they pinned.

**Our definitions live in the repository.** Agents, environments and skills are all version-controlled files, and `ant apply` from the `ant` CLI syncs them, recording the agent's ID in `claude-lock.json`. When you see a web page describing an agent worth trying, follow the same route: write its files under `agents/<agent-name>/`, then run `ant apply`. Make changes by editing the file and re-running the command, because an update made outside the files causes the next `ant apply` to refuse to run. The CLI can also call the API from your shell, with `--transform` and `@file` inlining.

**Memory is attached deliberately.** The assistant recalls our style decisions between runs because each session attaches a memory store through the `memory_store` session resource. Stores support preconditions, versions and redaction. Memory store endpoints take the `agent-memory-2026-07-22` beta header, which the SDK sets for you. Adding `managed-agents-2026-04-01` to such a request as well returns a 400.